The usage credits toggle is found in claude.ai Organization settings, at https://claude.ai/admin-settings/usage. Seat-based Claude Enterprise plans must switch it on before using the Spend Limits API. Its label is one of two texts: "Turn on usage credits" or "Enable extra usage". A person who cannot turn it on should get help from the primary owner, an organization owner, or the organization's Anthropic account team.